**Members can't sign in to a deactivated Claude for Government organization**

Deactivation of a Claude for Government organization stops its members from signing in. It also freezes the rest of the readiness checklist, since no other check, whether about credits, seats or products, can be cleared during the inactive period. Resolving this falls to Anthropic. On the organization's Readiness page, the condition shows up as an unfinished check named **Activate the organization**.